**Q: I counted 17 tools in the Chamelio connector for Claude. Is that the right total, and which ones deal with workflows, tasks and people?**

Seventeen is right. Seven of the Chamelio connector's tools cover workflows, tasks and users. The workflow tools are `list_workflows`, `get_workflow_schema` and `initiate_workflow`. For tasks, the connector has `list_tasks` and `get_task`, and for users it has `list_users` and `get_current_user`. In this area, Chamelio says Claude can show which tasks are in progress, what step each is waiting on and who is involved, and can start a new workflow run after confirming the values with the user. The other ten tools handle documents, search and Chamelio's AI legal agent.